**Table of contents in Agent Skill reference files**

A table of contents belongs at the top of any Agent Skill reference file longer than 100 lines. Reference files are the supporting documents linked from the Skill's main `SKILL.md` file. The list shows Claude the full scope of available information even during a partial read, after which Claude can read the complete file or jump to specific sections.

```markdown
# API Reference

## Contents
- Authentication and setup
- Core methods (create, read, update, delete)
- Advanced features (batch operations, webhooks)
- Error handling patterns
- Code examples

## Authentication and setup
...
```